A first-year litigator keeps getting the factual background of her briefs returned with "too argumentative" in the margin, yet she is also told that it should persuade.

The brief-section-drafter skill in the litigation-legal plugin of Anthropic's claude-for-legal repository reconciles these demands by describing a statement of facts as "advocacy through selection and sequence, not argument." It tells Claude to proceed chronologically unless there is a reason not to. Framing comes from choices about which facts lead, which get one line, and which are omitted when they are neither necessary nor helpful.

The skill illustrates the boundary with a pair of sentences. "The contract unambiguously required X" is argument. "The contract stated 'X.'" is fact. The litigator can test her own sentences against that pair, quoting what a document said and saving characterization for the argument.